**Why the icd10-cm-skill Verifies Every Diagnosis Code**

The icd10-cm-skill, part of the healthcare plugin in Anthropic's anthropics/healthcare GitHub repository, turns a clinical note into the ICD-10-CM diagnosis codes a professional coder would submit on a claim. Its third step rests on one principle: a code must come from a lookup, not from memory. The lookup source is the ICD-10 Codes connector, which is bundled with the plugin and holds the current code set.

Claude is told to look up every diagnosis with the connector's tools, "including diagnoses you're sure you know." The skill's reasoning is that ICD-10-CM code sets change every October, so a remembered code for a common condition can be out of date. The connector is to be trusted over recall. To illustrate, the skill cites "depression, unspecified," which it says has been F32.A rather than F32.9 since 2022.

Finding a code through search does not finish the job. After choosing one, Claude is to confirm it with either the `lookup_code` tool or the `validate_code` tool, since every code placed on the claim has to be both valid and billable.

The same principle governs the case where no lookup is possible. If the connector's tools are unavailable, the skill directs Claude to stop, tell the user that the ICD-10 Codes connector needs to be installed or enabled, and produce no codes from memory. Codes recalled without verification are, in the skill's words, "exactly where stale-code-set errors come from."